**Leaving a setting out doesn't leave it alone**

Dropping a line from a Claude Tag channel's Terraform configuration does not preserve the stored value. The setting is cleared, and the channel then uses an inherited value, such as the one set on its Slack workspace. A channel's reply mode is the only setting that survives omission. The reason is that a Claude Tag Terraform resource describes the full settings of its channel or workspace, not a partial update. This applies to the `anthropic_beta_claude_tag_*` resources, which use the beta Claude Tag API for Claude Enterprise organizations.